**Putting Claude Code worktrees in a location of your choice**

By default Claude Code builds each worktree (an isolated working copy for a session) with `git worktree` and stores it under `.claude/worktrees/` at the repository root. You might want those directories elsewhere, or want your own logic to produce them, for instance with SVN, Perforce or Mercurial in place of git. In that case you can swap out the built-in creation step completely, placement included. The mechanism is a hook named `WorktreeCreate`, configured in `settings.json`, and pairing it with a `WorktreeRemove` hook handles cleanup when the session ends.